**Q: When I create a new tunnel in the Claude Console there's a "Set up programmatic access" option. I'm going to call this from code eventually, so it should be on, right?**

Not for the local quickstart. The Docker Compose quickstart for MCP tunnels on Claude Platform (research preview) relies on manual credential provisioning, and for that you leave **Set up programmatic access** off when creating the tunnel.

In the manual flow you handle credentials yourself: you copy the tunnel's Domain and Token from its **Connection** section, generate a CA and server certificate with OpenSSL, and upload the CA certificate through **Add certificate**. With the option off, Claude can still reach the sample server through the finished tunnel.